**Which commands should stop a database migration agent?**

A hotel-booking backend is moving to a new schema, with a Claude Opus 4.6 agent writing migrations and committing them. The developer worries about two things: old tables vanishing, and git history being rewritten after colleagues have pulled it.

Anthropic's sample autonomy-and-safety prompt for Claude Opus 4.6 lists both worries as examples that warrant user confirmation, under separate headings. The destructive group holds `rm -rf`, dropping database tables, and deleting files or branches. The hard-to-reverse group holds `git push --force`, `git reset --hard`, and amending published commits. Unguided, Claude Opus 4.6 might take steps of this kind, so the developer puts the list in the prompt, after an instruction to ask the user before proceeding:

```text
Examples of actions that warrant confirmation:
- Destructive operations: deleting files or branches, dropping database tables, rm -rf
- Hard to reverse operations: git push --force, git reset --hard, amending published commits
```